# Claude API features that store data, and what that means for ZDR and HIPAA

Anthropic rates each Claude API feature against zero data retention (ZDR, in two forms: Legacy ZDR and the beta Enterprise Frontier Safeguards ZDR, or EFS ZDR) and against HIPAA readiness, the arrangement relevant to protected health information (PHI). Several features keep data beyond a single response and are eligible for none of these arrangements. The ratings here apply to the Messages API, and the EFS ZDR ratings cover `api.anthropic.com` only.

Batch processing (`/v1/messages/batches`) is asynchronous, so it needs storage, and its data is retained for 29 days. The Batch API also refuses new batches for some organizations under EFS ZDR or with Anthropic Human Review off.

The Files API (`/v1/files`) holds an upload until it is explicitly deleted or reaches its configured expiration. This matters for PDFs. PDF support in `/v1/messages` is eligible for both ZDR and HIPAA readiness, but the HIPAA eligibility applies to PDFs sent inline through the Messages API and not to those sent through the Files API.

Programmatic tool calling (`/v1/messages` with the `code_execution` tool) is built on code execution containers, and its data is retained for up to 30 days.

Agent Skills (`/v1/skills`, or `skills` on `/v1/messages`) and the MCP connector (`mcp_servers` on `/v1/messages`) retain data according to Anthropic's standard policy. MCP tunnels (`/v1/tunnels`), a research preview, are likewise ineligible for ZDR and HIPAA readiness.

The API can't be relied on to block these features. Under either form of ZDR, data that an ineligible feature handles falls outside the arrangement and follows that feature's own retention policy. An organization with HIPAA readiness enabled must not send PHI through them.